A product manager at a meal-kit company wants one continuous usage timeline for a Claude project called "Menu planning," which the team upgraded from the classic format last month. The developer has been hunting through responses for a parent ID to join on.

No such field exists in the Claude Enterprise Analytics API. Upgrading a classic project (a bundle of chats) archives it and creates a project in the new projects experience with its own ID starting with `chan_`. The chats stay in the classic project. Afterward, the upgraded project can appear under its classic ID on `/v1/organizations/analytics/apps/chat/projects` and under its `chan_` ID on `/v1/organizations/analytics/projects`, and nothing in either row links the two. To draw one timeline, the developer has to keep a separate mapping between the two IDs in the company's own system and fetch each half from its endpoint.